Criteria in the anthropics/k12-teacher-skills rubrics score independently of one another. A fail on `R2`, a criterion in the Rigor category, says something specific about cognitive demand and not merely that the output is "bad." The repository's evals README suggests that, depending on the situation, evaluators consider tracking per-criterion pass rates across a prompt suite instead of relying on aggregate scores, since aggregate pass rates can mask meaningful gaps.